**`text` blocks during async tool calls: not a complete record**

A `text` block is one way that Claude's writing reaches an application through the Claude API, but it isn't the only one. On some models, what Claude writes before a tool call can be returned as a `thinking` block instead, and a call to `wait` counts as a tool call here. With `thinking.display` at its default on those models, the `thinking` block is empty. An application that reads only `text` blocks during async work can therefore miss what Claude said.